After deploying a corporate launcher for Claude Code, an administrator needs to confirm how the launcher value was parsed and whether it is applied at all. Versions before v2.1.208 ignore `CLAUDE_CODE_PROCESS_WRAPPER`, versions before v2.1.210 ignore `processWrapper` with no error, and Windows ignores the variable. Two checks display the resolved launch command. Inside a session, run `/status` and read the Self-exec entry. At a shell prompt, run `claude daemon status`. Either one is useful for a value with arguments, such as `/opt/corp/launcher --profile cc`.